Someone who learns to manage context, to use skills for tasks that repeat, and to automate the right things gets correct results from AI more often. Claude Academy's tutorial "Building AI-fluent organizations" names these three practices as ways people improve at demanding work with AI. The measure that climbs as they learn them, the frequency with which a task comes out right, is called task success.